**Q: I figured every `client.skills.versions` method starts with the skill ID, so that's what I passed to `retrieve`. Is that wrong?**

It is. In the Anthropic TypeScript SDK, only `create` and `list` take the skill ID first. `retrieve` and `delete` take the version as their first argument.

```
client.skills.versions.create(skillID, { ...params }) -> SkillVersion
// POST /v1/skills/{skill_id}/versions
client.skills.versions.list(skillID, { ...params }) -> SkillVersionsPageCursor
// GET /v1/skills/{skill_id}/versions
client.skills.versions.retrieve(version, { ...params }) -> SkillVersion
// GET /v1/skills/{skill_id}/versions/{version}
client.skills.versions.delete(version, { ...params }) -> DeletedSkillVersion
// DELETE /v1/skills/{skill_id}/versions/{version}
```

The first argument matches the last placeholder in each path: `{skill_id}` for the two calls on a skill's collection of versions, and `{version}` for the two calls on a single version.